Tools, in the Model Context Protocol (MCP), are actions that Claude can perform. Search, create, and modify are typical examples. An MCP server exposes tools alongside two other kinds of capability: resources, which are data, and prompts, which are predefined interactions. Every MCP tool must also declare two annotations, `readOnlyHint` and `destructiveHint`, which Claude and users read to understand what the tool can do.